**Whiteboard session: routing a support product's requests across Claude models**

A support product has three kinds of traffic: quick ticket tagging, drafted replies, and long investigations that an agent works through. The team wants a routing rule and first removes the criteria that cannot separate the candidates. Claude Fable 5.2, Claude Opus 5.6, Claude Sonnet 5.6, and Claude Haiku 5.5 each offer a 1M-token context window and 128K max output, so size decides nothing.

These columns remain:

| Model | Input / output per million tokens | Latency | Thinking | Default effort (Claude API) |
| :-- | :-- | :-- | :-- | :-- |
| Claude Haiku 5.5 | From $0.10 / $0.50 | Fastest | Adaptive | `medium` |
| Claude Sonnet 5.6 | $2 / $10 | Fast | Adaptive (always on) | `medium` |
| Claude Opus 5.6 | $4 / $20 | Moderate | Adaptive (always on) | `medium` |
| Claude Fable 5.2 | $8 / $40 | Moderate | Adaptive (always on) | `high` |

The team tentatively assigns tagging to Claude Haiku 5.5 and replies to Claude Sonnet 5.6, because users wait on both. Investigations will be trialed on Claude Opus 5.6 and Claude Fable 5.2.

Two cautions go on the board. First, latency labels only rank models within the current lineup. Real response time shifts with prompt length, output length, and thinking effort, so the team will measure it.

Second, the trial needs an explicit effort setting. Under adaptive thinking the model decides how much to think, and the effort parameter steers it. With defaults, Claude Fable 5.2 would run at `high` and Claude Opus 5.6 at `medium`. One engineer suggests capping thinking with `budget_tokens`, but that is extended thinking, the manual mode of earlier models. For Claude Fable 5.2 the team will adjust effort.